`"between_tools"` is the `thinking.type` value that Claude Sonnet 5.5 uses to turn off thinking on the Messages API, at `high` effort or lower. Under this value Claude Sonnet 5.5 does no thinking up front. Its progress updates still arrive as thinking blocks, and a request that has no tools returns only text. The Python SDK argument is:

```python
thinking={"type": "between_tools"}
```